**Profile management works, but customer billing returns 403**

Your operator service account manages user profiles without trouble, and the requests that you pay for go through. Yet when it sends a request alone, with `bill_to: "user_profile"` in `billing_policy` for a linked customer, the response is `403 user_profile_not_billable`. In Linked billing, part of the Claude Platform OAuth beta, this pattern is the expected result of one setting, under which only a customer's own access token can bill them. That setting is `disable_operator_only_auth`.